**Q: I hand-labelled 40 cases, and my LLM judge matched me on 72% of the obvious ones. Good enough to start tuning my Claude API prompt against its scores?**

Not yet. The method is right, provided you labelled those cases independently of the judge: calibration means validating it on a few dozen human-labelled cases and reporting the agreement. But 72% on clear-cut cases is well below the mark of about 90%, so the judge prompt needs another iteration before its scores can steer changes.

Revise the prompt, measure again, and publish the agreement figure with your results. For a taste metric graded by a judge, that number is what lets a cautious owner trust the scores at all.